Elena, a consultant who codes in Cursor and also uses Claude Code, is trying to connect her tools to the hosted service that holds her agent's email. The connection is not working, and she is unsure how the sign-in step or the key should be set up.

The part of the AgentMail plugin meant for this is `agentmail-mcp`. Listed in the Claude marketplace, it configures or troubleshoots the hosted AgentMail MCP server. The clients it names are Codex, Claude Code, Cursor, Claude.ai and ChatGPT, and it also applies to another Streamable HTTP MCP client. Its listing says to use it for topics such as installation, OAuth and API-key headers. Both of Elena's tools are on the client list, and her two doubts correspond to OAuth and API-key headers.